**Design note: where each feature lives in the chief of staff agent**

The Claude Cookbook's chief of staff agent (published September 12, 2025) is a Python project on the Claude Agent SDK. Most of its behavior is defined in files under one directory, `chief_of_staff_agent`.

| Location | Purpose |
|---|---|
| `CLAUDE.md` | Memory: context such as budgets, runway and revenue |
| `.claude/output-styles` | Output styles for different audiences |
| `.claude/commands` | Slash commands, which are shortcuts that expand to full prompts |
| `.claude/agents` | Subagents, the specialists that receive delegated work |
| `.claude/hooks` | Hook scripts that run automatically around tool calls |
| `.claude/settings.local.json` | Configuration that says when each hook fires |

Scripts such as `hiring_impact.py` are executed with the Bash tool.

**How the files cooperate.** A user types `/budget-impact`. That shortcut expands into the full prompt stored in `.claude/commands`, and the prompt steers the main agent toward the `financial-analyst` subagent defined in `.claude/agents`. Hooks can observe the subagent too: should the analyst invoke `hiring_impact.py`, the call is recorded in `chief_of_staff_agent/audit/tool_usage_log.json`.

**What stays in Python.** The agent loop sits in `chief_of_staff_agent/agent.py`. Fixed choices are made there: the system prompt, max turns, allowed tools and working directory. Callers see only `send_query()`, which accepts four parameters: `prompt`, `continue_conversation`, `permission_mode` and `output_style`.

```python
from chief_of_staff_agent.agent import send_query

result, messages = await send_query(
    "/budget-impact hiring 3 senior engineers. Save your insights by updating the 'hiring_decision.md' file in /output_reports or creating a new file there",
    output_style="executive",
)
```

`send_query()` is a helper written for this example and is imported from the project, not from `claude_agent_sdk`.